Approved leave days are paid as PTO (paid time off) or sick time instead of being counted as worked, while a request still pending gets flagged. To apply these rules with Gusto data, Claude pulls the period's leave using `status: approved` and does not ask for request notes, since the tool withholds them. The tool is `list_time_off_requests`, and the instructions come from the payroll-prep skill in Anthropic's Small Business plugin.